A slow first response after traffic has been quiet has three remedies in Claude API prompt caching. An application can pre-warm the cache, choose a longer cache duration (the TTL), or send keep-alive requests. None of these is free, since all three appear on the bill, so the decision rests on comparing what the chosen remedy costs with the time it takes off that first request.